The php-lsp plugin is a Claude Code plugin kept in the `plugins/php-lsp` folder of Anthropic's `claude-plugins-official` repository on GitHub. It brings Intelephense, a language server for PHP, to Claude Code. Through Intelephense, the plugin provides code intelligence and diagnostics for PHP. The repository's `/plugins` directory, where php-lsp sits, holds the internal plugins that Anthropic develops and maintains.